Gusto payroll is Anthropic's example of a Claude for Small Business workflow that stops short of the last step. Claude stages the payroll in Gusto, and the business owner is the one who submits it. Anthropic says that some of the product's workflows are built this way, and it lists the practice among the controls in Claude for Small Business, its set of connectors and ready-to-run workflows for small business owners.